Running a two-person studio, Hannah likes to know roughly what a coding session is costing her before it gets long. She would rather glance down than go looking.

A Claude Code status line can keep the figure on screen. This bar at the bottom of Claude Code runs a script, feeds it session JSON on stdin, and displays what it prints. The field `cost.total_cost_usd` holds the estimated session cost in US dollars.

Two cautions apply. The number is computed client-side at list price unless a `modelPricing` table is in effect, so it may differ from her actual bill. It also resets to $0 when `/clear` starts a new session, which means it is not a running total for the day.

```python
import json, sys
cost = json.load(sys.stdin)["cost"]["total_cost_usd"]
print(f"est. ${cost:.2f}")
```